**Signing in to MCP servers from remote VS Code windows**

In a container, WSL or SSH window, completing an MCP server sign-in from the panel can be done by pasting the redirect URL into a dedicated field. Signing in through Console without an API key being created also became possible. Both options were added to Claude Code's VS Code extension on November 13, 2026, in version 2.1.325.